Sign-in scopes, tokens, and claims are the values that sign-in requests and ID tokens use when an application lets people sign in with Claude on Claude Platform. A request can ask for an identifier for the user's account and, optionally, the user's email address and name. After the user approves, the app receives those details in a signed ID token. Each sign-in runs as an OpenID Connect (OIDC) authorization code flow with Proof Key for Code Exchange (PKCE), with Anthropic as the OpenID provider. Signing in with Claude is a Beta Service, so endpoints, parameters, and behavior can change.